**Q: Could an attacker hand my agent their own access token inside a ticket or web page and have it used?**

Yes, against any allowed host. A Claude Managed Agents (beta) sandbox can use any credential that a command supplies, even one that someone hid in text the agent reads. The environment filters by host, and the sandbox can send uploads to a host it allows.

That makes the choice of hosts matter. Follow two rules for `allowed_hosts` in a `limited` cloud environment. List only hosts you operate or trust, and avoid `*.` wildcards and shared-hosting domains where anyone can publish content.